**How a member's effective spend limit is resolved (Claude Enterprise)**

The effective spend limit of a Claude Enterprise member is evaluated in this order:

1. **Individual limit:** if one is set, it applies regardless of group membership.
2. **Group limit:** with no individual limit, the system checks the member's groups. If several have spend limits, the Multi-group spend limit setting determines whether the higher or lower one applies.
3. **No limit:** if the member has no individual limit and belongs to no group with a spend limit, no spend limit is applied.